An engineer at a tour operator has finished defining a custom trip card for her booking assistant, but the agent does not know about it yet. She also has a colleague who runs the same agent by a different route and will need the card too.

In the anthropics/commerce-agents repo, her definition is a `PresentationExtension`, the object that describes a vertical's own UI component. How it reaches the agent depends on the path. When she constructs a `ShoppingAgent` or a `MerchantAgent`, she passes it as `extra_presentation_tools`; the file `examples/travel/api/main.py` shows this in use.

Her colleague, on the Agent SDK or MCP path, does something else. He either subclasses the toolset or passes `executor_class=`, so that the executor receives the extension as `extensions`.